Claude for iOS is updated manually in four steps:

1. Open the App Store.
2. Tap the "My Account" button or your photo at the top of the screen.
3. Scroll down to see pending updates.
4. Tap "Update" next to Claude for iOS.

The last step moves the app to the newest version. For Claude for Intune, the managed version for Enterprise plans, the IT team controls updates if the organization installed it through Intune.